Gwen administers Claude Code settings for a game studio. She tries to write a rule that permits web searches only for certain topics, putting a pattern in parentheses after the tool name the way she has for other tools, and she can't find a form that works.

No such form exists for this tool. Permission rules for Claude Code's WebSearch tool take no specifier, which is the part of a rule that narrows it to particular inputs. The only valid entry is the bare name `WebSearch`, placed in either `allow` or `deny`. To block searching, Gwen adds this to a settings file:

```json
{
  "permissions": {
    "deny": ["WebSearch"]
  }
}
```

To permit searching, she puts the same bare `WebSearch` entry under `allow` instead. The rule covers the tool as a whole.